Organizations often mix multi-agent patterns so that the resulting system fits their particular business requirements, Anthropic reports in its guide "Building Effective AI Agents". The patterns being mixed take three different stances on how agents are coordinated: control from a center, autonomy distributed among the agents, or structured orchestration of steps. What separates them at the core, in the guide's term, is their coordination philosophy.